**Session exists already. How do I give it a task from Python? (Claude Managed Agents)**

Send it a `user.message` event with `client.beta.sessions.events.send`. The first argument is the session's ID, and `events` is a list of event objects. The message's `content` is itself a list, here holding one `text` block:

```python
client.beta.sessions.events.send(
    session.id,
    events=[
        {
            "type": "user.message",
            "content": [
                {"type": "text", "text": "List the files in the working directory."}
            ],
        },
    ],
)
```

In this Python SDK example, `session` is the object returned when you created the session. Claude Managed Agents is in beta, and a session created without `initial_events` does no work until a user event like this one arrives.